# Decision Guide: Where Information Belongs in a `/runbook` Document

The `/runbook` skill in Anthropic's Operations plugin writes operational runbooks, which are step-by-step procedures for recurring tasks. This guide covers when the skill fits and where each piece of information goes.

**Is the skill the right tool?** It is meant for a task that on-call or ops staff must run repeatably, for tribal knowledge that needs to become exact commands, for an existing procedure that lacks troubleshooting and rollback steps, and for escalation paths that still have to be written.

**Which section holds what?** The Markdown template runs in a fixed order: Purpose, Prerequisites, Procedure, Verification, Troubleshooting, Rollback, Escalation, History.

- If something is needed before starting, such as access or a permission, a tool or system, or data or an input, it belongs in the Prerequisites checklist.
- If it confirms that the task completed successfully, or names something to check, it belongs in the Verification checklist.
- If it is a problem that the operator can see, it becomes a row in the Troubleshooting table, under Symptom, Likely Cause and Fix.
- If it undoes the procedure after something goes wrong, it goes under Rollback.
- If it says when to escalate, to whom and how to reach them, it fills the Escalation table's Situation, Contact and Method columns.
- If it records a past run, it goes in the History table as Date, Run By and Notes.

**How much should be said about failure?** The skill advises including failure modes, meaning what can go wrong at each step together with what to do about it.